**How to archive or delete a Claude Managed Agents session safely**

When a user asks for a Claude Managed Agents session to be archived or deleted, seeing `session.status_idle` on the event stream is not sufficient clearance. Two separate conditions can get in the way.

**Step 1: deal with open workflow runs.** If the session has a workflow run open, its status cannot be trusted as a signal. An archive or a delete might return a 400 even though the session reads `idle`. An archive that does go through ends the run. Before making either call, ask the agent to stop its runs, or wait for every run to end.

**Step 2: wait for the queryable status to catch up.** The SSE stream announces idle slightly sooner than the status returned by the API changes. A client that calls `sessions.delete()` or `sessions.archive()` inside that gap gets a 400 with the message "cannot delete/archive while running." The error is intermittent, since it depends on timing. Polling closes the gap. This TypeScript, using the SDK's `client.beta.sessions` methods, retrieves the session up to 10 times with 200 ms between attempts:

```ts
let s
for (let i = 0; i < 10; i++) {
  s = await client.beta.sessions.retrieve(session.id)
  if (s.status !== 'running') break
  await new Promise(r => setTimeout(r, 200))
}
```

**Step 3: act on the last status read.** Archive only when the status has moved off `running`:

```ts
if (s?.status !== 'running') {
  await client.beta.sessions.archive(session.id)
}
```

A session that still reports `running` once the roughly 2 seconds of polling are over should be left unarchived. Give it time to settle, or escalate.